The design team's Slack channel is chatty, and Lena wants Claude to speak there only when someone calls on it by name.

Claude Tag, which is Claude working in a team's Slack channels, handles this with `How Claude participates`, found on the General tab of a channel's admin page. It starts out as `Respond automatically`. Switching it to `Only when @-mentioned` limits Claude Tag's replies in that channel to messages that mention it.

Lena may not need an admin at all: a channel member can ask Claude Tag in Slack to make the change. The exception is when `Channel member edits` is set to `Block`, in which case Claude Tag declines the request.

The choice exists channel by channel. Neither a workspace nor the organization has an equivalent, so quieting several channels means changing each one.